Delivery order of user profile events, in the Claude API's organization webhooks beta, isn't reliable: events about restrictions and bans might come late or out of order. What Anthropic's design does ensure is that an event goes out only after the profile shows the change. Retrieving the profile therefore gives you that change or a later one, and your handler should act on it. Anthropic doesn't send these events while delivery isn't live.